To grant or withhold Claude Code cloud sessions or Remote Control for a particular role in a Claude Enterprise organization, the place to go is admin settings. Anthropic's changelog on claude.com gives the instruction directly: "Edit a custom role in your admin settings to set them." Inside the role being edited, the two permissions appear on the tab named Capabilities.